`<use_interesting_themes>` is a prompt block in `FRONTEND_AESTHETICS_GUIDE.md`, from Anthropic's archived `riv2025-long-horizon-coding-agent-demo` repository. It tells Claude to "Draw from established design languages and combine them in unexpected ways to create distinctive interfaces." The first group in its list of reference themes for inspiration is IDE/Terminal themes, and it names five of them: Monokai, Dracula, Tokyo Night, Nord and Everforest.